Amara, a bookkeeper at a translation agency, is checking a Claude token report. She added fresh input and output, got 2,175,500, and cannot see why the report's total says 5,375,500.

The report comes from Get Token Usage By Dimension, the Claude API's beta endpoint `GET /v1/organizations/analytics/usage`. In each row's `usage` object, `total_tokens` is the count across all token types, so cached tokens are part of it. The example response has exactly her figures:

- `uncached_input_tokens`: 1,284,500
- `cache_read_input_tokens`: 3,200,000
- `cache_creation`: 0 in both `ephemeral_1h_input_tokens` and `ephemeral_5m_input_tokens`
- `output_tokens`: 891,000

Together these make 5,375,500. Her sum left out the 3,200,000 tokens read from the cache. The same field drives the ranking of rows, since the default `order_by` value is `total_tokens`.